`IMeetingChatController` in the Zoom Meeting SDK handles in-meeting chat and file transfer and is obtained with `GetMeetingChatController()`. `IMeetingRecordingController`, obtained with `GetMeetingRecordingController()`, controls local and cloud recording. `IMeetingRawArchivingController`, obtained with `GetMeetingRawArchivingController()`, provides raw archiving for compliance. The Zoom plugin's singleton hierarchy guide places these three among the cross-platform controllers, the feature objects under the meeting service that are available on all platforms.